Changing the `type` in a Claude API telemetry destination's `workspaces` object without also sending `workspace_ids` starts the new list empty. What that means depends on the new type. An `include` destination covers only listed workspaces, so it covers none until one is added. An `exclude` destination covers everything not listed, so it covers every workspace in the organization. The update below, applied to an `exclude` destination, leaves it covering nothing.

```json
{ "workspaces": { "type": "include" } }
```